**Training `scvi.model.CondSCVI`**

`scvi.model.CondSCVI` is the conditional scVI model that the scvi-tools skill in Anthropic's bio-research plugin trains on single-cell reference data as the reference model for DestVI deconvolution. Setup points it at the `counts` layer and the `cell_type` labels. The model is created with `n_latent=20`, trained with `max_epochs=200`, and its `elbo_train` history is then plotted.

```python
scvi.model.CondSCVI.setup_anndata(
    adata_sc,
    layer="counts",
    labels_key="cell_type"
)

sc_model = scvi.model.CondSCVI(
    adata_sc,
    n_latent=20
)

sc_model.train(max_epochs=200)
sc_model.history['elbo_train'].plot()
```